One match is enough to end the lookup. A Claude Tag request from an Anthropic-hosted environment that fits a rule or credential in a workspace Bundle is decided there, and checking does not continue to Slack defaults or organization-wide Bundles. The complete sequence has four steps: channel, workspace, Slack defaults, then wider attachments like the organization. A match means either a domain entry (allow or block) or a Bundle credential. This sequence is the order of precedence, applied by Agent Proxy. Claude Enterprise organizations manage the entries through the beta Claude Tag API.